**The advisor's `model` during a Claude Fable 5.2 migration**

`model` in the advisor tool definition (the tool is in beta) must become `claude-fable-5-2` or `claude-mythos-5-2` when the executor, the model being advised, switches to Claude Fable 5.2. The advisor of a Claude Managed Agents agent needs the same update. In the tool definition, this change is an edit to `tools`, so make it in new conversations. A request that sends earlier thinking blocks back after the edit fails the prefix check, which catches mid-conversation changes, and returns a 400 error unless `prefix_mismatch_behavior` is `"drop_block"`.